To stop developers from running Claude Code without permission prompts, whether through `bypassPermissions` mode or `--dangerously-skip-permissions`, a Claude apps gateway policy sets one nested value to `disable`. To restrict how much developers' own user and project permission rules count, it sets a top-level value to `true`. Both are CLI-enforced, and they are `permissions.disableBypassPermissionsMode` and `allowManagedPermissionRulesOnly` respectively:

```yaml
code:
  permissions:
    disableBypassPermissionsMode: disable
  allowManagedPermissionRulesOnly: true
```